**Paywalls that fit an app's design system**

A developer using RevenueCat for in-app purchases may want a styled paywall that integrates with the design system their app already uses. Within Claude Code, creating such paywalls is assigned to one of the RevenueCat plugin's three specialized agents for more involved tasks. That agent is called Paywall Builder, and it comes with the RevenueCat plugin for Claude Code.